The memo template of the internal-investigation skill, in Anthropic's employment-legal plugin (claude-for-legal repository), assesses each determinative witness, meaning one whose account decides a finding depending on whether it is credited. It looks at four factors: internal consistency, corroboration, motive and demeanor. Demeanor holds the attorney's observations from in-person interviews and is left blank if not applicable or not observed. Each witness entry ends with an assessment of Credit, Do not credit or Partially credit, together with its basis.